**Our internal tooling stores every repo as an SSH remote or with `.git` on the end. Can I feed those strings straight to Claude Managed Agents when mounting?**

You need to convert them first. The `url` field of a `github_repository` session resource in Claude Managed Agents (beta) accepts the repository's HTTPS URL in one form: `https://github.com/<owner>/<repo>`, with no `.git` suffix. Any other form, SSH URLs included, is rejected with an `invalid_request_error`.

For a repository named `inventory` owned by `acme`, the value looks like this:

```python
{"type": "github_repository", "url": "https://github.com/acme/inventory"}
```

Have your tooling build the URL from the owner and repository name rather than passing a stored remote through. The field is spelled `Url` in C# and `URL` in Go.